**Decision guide: choosing a connection path for Claude's Office add-ins**

An IT admin deploying Claude for Excel, PowerPoint, Word, or Outlook through a third-party platform selects one of four connection paths, meaning the route by which the add-in reaches Claude. End users get an identical interface on all four, so the decision turns on the infrastructure the organization has.

**The organization runs an LLM gateway.** Choose the LLM gateway path. Requests pass through the gateway, such as LiteLLM, Portkey, or Kong, on to the chosen provider, which is the same pattern Claude Code uses. The IT team provides a gateway URL and an API token.

**Claude access is on Amazon Bedrock.** Bedrock direct authenticates via Microsoft Entra ID and calls Bedrock with no intermediary. It needs an AWS account with Claude model access enabled in the target region, plus an IAM OIDC identity provider and a role configured to trust Entra ID tokens.

**The Bedrock region is in AWS GovCloud (US).** Bedrock direct does not support those regions. A gateway operated by the organization is an alternative, with the caveat that Anthropic has not tested a gateway with Amazon Bedrock in GovCloud.

**Claude access is on Google Cloud.** Vertex AI direct authenticates through Google OAuth and calls Vertex AI directly.

**Claude access is on Microsoft Foundry.** Foundry direct calls the organization's Foundry resource itself and offers a second choice, the credential. The keyless option authenticates with each user's Microsoft Entra ID token. The other option uses the resource API key, which appears in Azure Portal under the Foundry resource, Keys and Endpoint, KEY 1.